**Q: My Claude 3D design looks great, but where's the parts list? I also tweaked a piece myself, so are the instructions still right?**

Look in the Build it view, which every design in Claude 3D Builds (beta on Pro, Max, and Ultra plans) has. It shows the parts you need and can include files for making them. Assembly steps may not be there, and if they're missing you can ask for them in the chat. Your tweak does matter: editing a design by hand can put the steps in Build it out of date. Click "Update" and Claude will bring them in line with the edited design.